Accuracy on the Claude Cookbook's desk agent tasks stayed statistically flat across three Opus 5.5 configurations tested on the Claude API (published November 2, 2026), yet wait times differed. The lightest setting was 13% faster at p50 (the median), a significant gain, though its p90 (90th percentile) stayed at 11.8s. The heaviest was significantly slower on both measures: 7% at p50 (6.6s) and 12% at p90 (13.2s). These were the low and high levels of effort, measured against medium, and they suggested medium was more than those tasks needed.